A model-railway layout planner gives Claude a fixed allowance of reasoning tokens to work out whether curves fit a baseboard. The C# code has run untouched for a long time, but a switch to a newer model makes each call come back with a 400.

The culprit is `new ThinkingConfigEnabled { BudgetTokens = N }`, the budget form of thinking. It is removed on Fable / Mythos 5/5.1/5.2, Opus 4.7+ and Sonnet 5+, and those models return a 400 when it is sent. On Opus 4.6 and Sonnet 4.6 it is deprecated.

Adaptive thinking replaces it on every one of these models. Claude then decides dynamically when and how much to think, so there is no token count to supply. In the Anthropic C# SDK's `MessageCreateParams`:

```csharp
Thinking = new ThinkingConfigAdaptive { Display = Display.Summarized },
```

The `Display` setting opts in to summarized thinking text.